**Which method updates what in the Zoom Mail API**

Resources in the Zoom Mail API are not all changed with the same HTTP method. The Mail reference in the Zoom plugin for Claude (partner-built, in Anthropic's knowledge-work-plugins repository) shows the differences. Paths on this page continue from `/emails/mailboxes/{email}`.

| Resource | Update call | Operation ID |
|---|---|---|
| Draft | PUT `/drafts/{draftId}` | `update_draft_email` |
| Label | PUT `/labels/{labelId}` | `update_label_in_mailbox` |
| Label | PATCH `/labels/{labelId}` | `patch_label_in_mailbox` |
| Message | POST `/messages/{messageId}/modify` | `update_email` |
| Vacation response | PUT `/settings/vacation` | `update_mailbox_vacation_response_setting` |

**Drafts** are updated on the same path that serves GET (`get_draft_email`) and DELETE (`delete_draft_email`). The collection path `/drafts` handles listing with GET (`list_draft_emails`) and creation with POST (`create_draft_email`), and POST `/drafts/send` sends one (`send_draft_email`).

**Labels** accept both PATCH and PUT on the single-label path, alongside GET (`get_label_in_mailbox`) and DELETE (`delete_label_from_mailbox`). On `/labels`, GET lists them (`list_labels_in_mailbox`) and POST creates one (`create_label_in_mailbox`).

**Messages** follow another pattern. The path `/messages/{messageId}` lists only GET (`get_email`) and DELETE (`delete_email`), and changes go through POST sub-paths. Besides `/modify`, there is `/trash` (`trash_email`), which moves the email to the TRASH folder, and `/untrash` (`untrash_email`), which moves it back out.

**The vacation response setting** has one path and two operations: the PUT in the table, and GET (`get_mail_vacation_response_setting`) for reading it.